**Where does `EffortLevel::High` actually plug in? I have `.thinking(...)` on my Claude request in Rust and can't see a spot for it.**

It goes inside an `OutputConfig`, which has its own setter. The Claude API Rust SDK keeps the two settings apart on `MessageCreateParams`: `.thinking(...)` receives the thinking config, and `.output_config(...)` receives the effort level.

```rust
use anthropic::types::messages::{EffortLevel, OutputConfig, ThinkingConfigAdaptive};

let params = params
    .thinking(ThinkingConfigAdaptive::new())
    .output_config(OutputConfig::new().effort(EffortLevel::High));
let message = client.messages().create(params).await?;
```

Here `params` is your existing `MessageCreateParams` and `client` comes from `Client::from_env()`. The call uses the regular `client.messages()` path. Accepted thinking and effort settings differ by model, so confirm that the model named in your request supports the ones you set.